The web-fetch permission prompt in Claude Desktop, which asks whether Claude may fetch a web page, got a new default in v1.21459.0 (2026-07-14). When the "Allow all for this website" grant is available, the prompt defaults to it. When that grant is not available, "Allow once" remained the default. Pressing Enter always answers "Allow once", even when the site-wide option is the default.